# Total, leaderboard or timeline: picking a result shape for Claude usage data

One endpoint, `GET /v1/organizations/analytics/usage`, can answer quite different questions depending on a few parameters. It belongs to Claude Platform's Usage and Cost Analytics API, which is in beta and needs the `anthropic-beta: analytics-usage-cost-2026-08-24` and `anthropic-version` headers.

Whatever shape you choose, rows look alike. The period covered is in `starting_at` and `ending_at`, all dimensions are in `group`, and the metrics are in `usage`. The cost endpoint, `GET /v1/organizations/analytics/cost`, puts its metrics in `cost`.

| You need | Send | You get |
|---|---|---|
| One figure for the range | Neither `group_by[]` nor `time_bucket_width` | A single row with the total |
| A leaderboard | `group_by[]` and a metric in `order_by` | One row per combination of grouped dimensions, biggest first |
| The smallest consumers | The same, plus `order=asc` | That ranking reversed |
| The busiest periods | `time_bucket_width` with a metric ordering | Bucketed rows ranked across the entire range |
| A timeline | `time_bucket_width` and `order_by=time` | One bucket after another, newest first |

`time_bucket_width` is optional and accepts `1m`, `1h` or `1d`. It divides every combination along UTC boundaries, and a row's start and end then become the edges of its bucket.

The last two table entries are easy to confuse. Bucketing alone keeps the default ranking, so a busy Tuesday can precede a quiet Monday. Chronological output requires `order_by=time`. Adding `order=asc` to a timeline starts from the oldest bucket, and inside each bucket the largest rows lead.

Expect gaps in bucketed output. A bucket without usage or cost yields no rows, and a recent one might be missing because its data has not arrived.